A DevOps engineer already has a named AWS profile set up on his workstation. He wants to run a desktop-controlling Claude agent through his AWS account and wonders which sign-in method to pick.

The README of the Anthropic Computer Use Demo, in anthropics/claude-quickstarts, marks one Bedrock option as suggested: using the host's AWS credentials file and an AWS profile. He names the profile, sets the provider and region, and mounts `$HOME/.aws` at `/home/computeruse/.aws` so the container can read the credentials file:

```bash
export AWS_PROFILE=<your_aws_profile>
docker run \
    -e API_PROVIDER=bedrock \
    -e AWS_PROFILE=$AWS_PROFILE \
    -e AWS_REGION=us-west-2 \
    -v $HOME/.aws:/home/computeruse/.aws \
    -v $HOME/.anthropic:/home/computeruse/.anthropic \
    -p 5900:5900 \
    -p 8501:8501 \
    -p 6080:6080 \
    -p 8080:8080 \
    -it ghcr.io/anthropics/anthropic-quickstarts:computer-use-demo-latest
```

The credentials need appropriate permissions to use Claude on Bedrock.